Claude 2 (`claude-2.0`), Claude 2.1 (`claude-2.1`), and Claude Sonnet 3 (`claude-3-sonnet-20240229`) are retired on Anthropic-operated platforms such as the Claude API. Anthropic deprecated all three on January 21, 2025 and retired them on July 21, 2025. For Claude 2 and Claude 2.1, the recommended replacement is `claude-opus-4-8`. For Claude Sonnet 3, it is `claude-sonnet-5-5`.